Changing an approved policy belongs to the policy owner, after review and approval, in the workflow of Anthropic's regulatory-legal plugin. A user who asks Claude to apply a proposed redraft to the source policy is therefore meant to get an explanation of that division of roles, along with an offer to update the gap tracker once Claude is told the redraft has been reviewed and approved. This scope limit is written into `/policy-redraft`, a skill in the anthropics/claude-for-legal repository.